A clinical operations lead at a device startup wants to trace where the enrollment figures in a drafted protocol's statistics chapter came from. In Anthropic's clinical-trial-protocol skill, the answer is one file. The Step 4 subskill, `04-protocol-operations.md`, performs the sample size calculation before Section 9 is generated, asking the user for parameters and running a calculator script. It then tells Claude to write Section 9 (Statistical Considerations, about 600 lines) using the results stored here:

```
waypoints/02_sample_size_calculation.json
```

For Section 9.2 (Sample Size Determination) the instruction is stricter: "Use exact values from `waypoints/02_sample_size_calculation.json`." Template placeholders such as `effect_size`, `alpha`, `power` and `n_per_arm` are marked as coming from that calculation, so the lead can compare the drafted text against the file.